# How to Receive Your First Zoom Transcript with `@zoom/rtms`

The partner-built Zoom plugin in the anthropics/knowledge-work-plugins GitHub repository has an RTMS skill, and that skill includes an SDK Quickstart. The quickstart presents the official `@zoom/rtms` SDK as the fastest way to receive Zoom RTMS media, meaning audio, video, transcripts, chat and screen share. These steps follow its minimal setup.

**Step 1: Check Node.js and install.** You need Node.js 20.3.0 or later, and Node.js 24 LTS is recommended.

```bash
npm install @zoom/rtms express
```

**Step 2: Add credentials.** Put the app's client ID and client secret in a `.env` file.

```bash
# .env
ZM_RTMS_CLIENT=your_client_id
ZM_RTMS_SECRET=your_client_secret
```

**Step 3: Handle the webhook and join.** Register a handler with `rtms.onWebhookEvent`. The SDK starts the webhook server automatically.

```javascript
import rtms from "@zoom/rtms";

const RTMS_EVENTS = ["meeting.rtms_started", "webinar.rtms_started", "session.rtms_started"];

rtms.onWebhookEvent(({ event, payload }) => {
  if (!RTMS_EVENTS.includes(event)) return;

  const client = new rtms.Client();

  client.onTranscriptData((data, timestamp, metadata) => {
    const text = data.toString('utf8');
    console.log(`${metadata.userName}: ${text}`);
  });

  client.join(payload);
});
```

The handler ignores any event that is not an RTMS start event. For a start event, it creates a client with `new rtms.Client()`, attaches the transcript callback and passes the webhook payload to `client.join(payload)`. The SDK takes care of all the WebSocket complexity from there, and each piece of transcript is printed with the speaker's name in front of it.